To take a Zoom Video SDK app from nothing to a finished session, a developer first creates the client, then calls `init`, and then calls `join`. Only once the join has happened does the app fetch the stream through `getMediaStream`. Starting audio and video comes fifth, with rendering driven by events, and the last step is leaving the session and cleaning up. This six-step sequence is what the partner-built Zoom plugin, in Anthropic's knowledge-work-plugins repository, calls the "Canonical Order" in its Video SDK session lifecycle reference.